**What does the digest skill in Anthropic's Enterprise Search plugin actually do?**

The digest skill scans recent activity across all of a user's connected sources and generates a structured daily or weekly digest that highlights what matters. It belongs to the Enterprise Search plugin in Anthropic's GitHub repository anthropics/knowledge-work-plugins, in the file `enterprise-search/skills/digest/SKILL.md`. The plugin searches a company's tools, such as email, chat, documents and wikis, from one place. It is designed primarily for Cowork, Anthropic's agentic desktop application, though it also works in Claude Code. A source here means a connected tool from which the digest can draw recent activity.